Two developers at a property-management firm have long-running agents whose histories need shrinking. Amara's agent is pinned to an older model. Kenji wants the recaps of past work written by a less expensive model than the one doing the main job.

Both fit SDK-based compaction, which is the `compaction_control` parameter in the Anthropic Python SDK. It compresses the conversation into a summary when token usage exceeds a configurable threshold. According to the Claude Cookbook compaction recipe published November 24, 2025, this approach is useful when using an older model, as Amara does, or when a different, cheaper model should handle summarization, as Kenji wants.

Their colleague on Opus 4.6 with neither need gets a different recommendation: server-side compaction, which manages context automatically with no SDK-level configuration. Amara and Kenji need Python 3.11 or higher and Anthropic SDK 0.74.1 or later.